Preparing a workshop, an instructor runs the project's reset command between rehearsals and assumes every trace of the previous run is gone. Is the agent's shared storage really clean?

Not necessarily. In Anthropic's archived riv2025-long-horizon-coding-agent-demo, LEARNINGS.md records that a stale `agent_state.json` on the EFS volume the container mounts survived `make reset`. A fix that deletes state files before the subprocess starts was applied to `bedrock_entrypoint.py`.

For a truly clean slate, the notes also suggest that `make reset` optionally delete the EFS `generated-app/` directory, and they sketch a target for it:

```makefile
reset-efs:
    # Run inside a container that mounts the EFS volume
    aws ecs run-task ... --command "rm -rf /app/workspace/agent-runtime/generated-app"
```

This is a proposal with arguments left out, not a finished command. The alternative the notes give is to document that `make reset` alone is not sufficient for a fully clean EFS state.